# Worked Example: Three Friends Plan a Weekend with Tineo and Claude

Suppose Maya has a Tineo account, which the Tineo plugin for Claude requires, and she is organizing a weekend away with Dan and Priya. Tineo is a travel-planning service that keeps flights, stays, transport, activities, tickets and travel documents in one shared itinerary, which a user updates with friends and an AI assistant as plans develop.

**Setting up.** Maya asks Claude to create the trip, add a hotel and a Saturday concert, and invite Dan and Priya as travel companions. Only Priya wants the concert, so Maya has Claude assign Priya and herself to that individual plan.

**Managing friends.** The plugin lists six friend-management tools, the named actions available to Claude: `friend_request_send`, `friend_request_accept`, `friend_request_decline`, `friend_request_resend`, `friend_requests_pending` and `friends_list`.

**Deciding together.** Inside Tineo, the group uses the shared itinerary, polls and checklists. Tineo offers these so that every traveler can help shape the trip and keep up with changes. The three run a poll on Sunday's activity.

**Preparing to leave.** Maya asks Claude to check the flight status and the trip weather, generate a packing list and review expenses.

**A change of plan.** Dan wants a different hotel, and Maya asks Claude to edit the item. The Tineo itinerary now shows the new hotel, but the original reservation still stands and the new one has not been made. Changes in Tineo do not book, cancel or change reservations with travel providers, and they do not charge Maya's card.